A two-person team building a meeting-notes summarizer skipped monitoring for its encryption key, reasoning that Anthropic would write to them if anything went wrong with it.

That holds for only one kind of failure. Their Claude Platform workspace has a customer-managed key (CMEK), a key in their own key management service that Anthropic encrypts data with, obtained through Enterprise Frontier Safeguards (beta) or Enterprise Data Controls. If the key is revoked or disabled, Anthropic usually sends an email. If the key management service simply can't be reached, no one is told.

The team needs its own alert for the second case. Requests can keep succeeding for up to an hour before failing, so watching the key management service directly can give earlier warning than failed calls do. Once failures begin, Messages API requests return a 503 error with the code `cmek_key_unreachable`, which the summarizer can alert on too.